Long audits were getting unwieldy for a bookkeeping agent on Claude Fable 5.2, so its developer replaced old spreadsheet lookups with a one-line stub before each request. This "micro-compaction" of old tool results rewrites messages already sent. Under preserved thinking, where a `thinking` block's `signature` records every message before it, the reasoning after the edit is lost (`drop_block`) or the request fails (`error`).

An audit should cover every path that shortens, summarizes, reorders or rewrites sent messages: sliding windows, keep-last-N, client-side summaries, trimmed tool results, media caps, and context-length recovery after an error. For paths that summarize, the developer also notes whether any turns are replayed verbatim after the summary, because that decides which fix recipe applies.

The Claude API compares the conversation as the client sent it, so the API's own threshold compaction and context editing never count as edits.